A video engineer finally gets pictures out of a Zoom meeting, but when she opens them they look garbled. The data is arriving, so something in how she handles it is off.

The Zoom plugin's raw video capture guide for the Zoom Windows Meeting SDK gives five checks for corrupted-looking frames. First, the data is YUV420 (I420), a format stored as three planes named Y, U and V, and must not be treated as RGB. Second, the buffer size should be `width * height * 1.5` bytes; a 1280x720 frame is 1.38 MB. Third, the planes must be written and read in the order Y, U, V. Fourth, U and V are each a quarter size, not half size. Fifth, rotation has to be handled correctly.

The planes come from these calls:

```cpp
char* yBuffer = data->GetYBuffer();
char* uBuffer = data->GetUBuffer();
char* vBuffer = data->GetVBuffer();
```